To show what the agent says while a Claude Managed Agents session runs, a Java program picks agent messages out of the event stream, walks their content blocks, and prints the text of each block that has any. The type check is `event.isAgentMessage()`, and the conversion to the typed message is `event.asAgentMessage()`.

```java
try (var stream = client.beta().sessions().events().streamStreaming(session.id())) {
    for (var event : stream) {
        if (event.isAgentMessage()) {
            event.asAgentMessage().content().forEach(block -> block.text().ifPresent(textBlock -> System.out.print(textBlock.text())));
        }
    }
}
```

This loop handles only messages, and iterating `stream` this way needs Anthropic Java SDK 3.3.0 or newer.